Priya has just taken over administration of her company's Claude API organization. Before she changes anything, she wants an inventory of the roles that already exist there, and she would like to pull it with a script instead of asking colleagues one at a time.

The Claude API's organization endpoints include an operation for this, called List RBAC Roles. It lists the RBAC Roles in the organization. Her script sends a `GET` request to this path:

```
GET /v1/organizations/rbac_roles
```

The path fits her situation because it contains no role ID. Priya does not have to know anything about a particular role beforehand, and the operation covers the organization's RBAC Roles as a collection. To take her inventory, she calls `/v1/organizations/rbac_roles` with the `GET` method.